**A rogue ticket and a rogue script share one safeguard**

Two problems look unrelated: a ticket that pushes an agent to cancel orders, and a sandbox script that sends the agent's key to an outside host. For the ticket, Claude Managed Agents (beta) relies on giving the agent the smallest tool set and separating untrusted input from powerful tools. For the script, it relies on storing credentials in vaults and limiting networking. A third control belongs to both groups, and that control is approvals for risky actions.